The `build-agent` skill in Anthropic's Small Business plugin covers the case where an owner has not just performed the task in the conversation. It tells Claude to anchor to a specific instance, using the prompt "Walk me through the last time you did this. What did you open first?" Claude is then to follow the actual sequence and ask what happened next, not what usually happens. The skill's stated reason is that an abstract description produces an abstract skill.